Stripping of earlier thinking is the default on Claude Haiku 4.5, which retains only the thinking blocks of the turn in progress. Claude Sonnet 4.5, Claude Opus 4.1, Claude Opus 4 and Claude Sonnet 4 behave the same way on platforms that still serve them. The strip happens once a Claude API request contains a new user message that isn't a tool result. Until then, blocks from earlier requests of the same turn stay in the context.